**What is the Oxylabs Web API plugin for Claude?**

Oxylabs Web API is a plugin listed in the Claude marketplace, and Oxylabs is the company that makes it. It gives Claude three capabilities, all delivered through the Oxylabs Web API service: live web search, page reading and company lookup. With the plugin added, Claude can search the current web, open and read a page, and look up a company. The plugin carries the same name as the underlying service it calls. Its listing on the marketplace offers an "Add to Claude" link for installing it.